**Q: I'm new to Claude Code and my `/mcp` list is long. Is there a quicker way to move through it than tapping the arrow keys?**

Claude Code 2.1.281 improved navigation in both the `/mcp` list and the `/workflows` list. They page with PgUp/PgDn and Home/End, and they accept j/k and the mouse like other lists. If you have rebound the `select:previous` or `select:next` actions, the arrows in these two lists follow your rebinds. One key in `/workflows` deserves care: pressing `x` there stops the run that the pointer is on, so check which row is selected first.